**Q: Zoom MCP gave me a recording resource URL. Fetching it returns `401`. Why?**

Most likely the follow-up fetch went out without the bearer token. In the partner-built Zoom plugin for Claude (anthropics/knowledge-work-plugins, `zoom-mcp` skill), the MCP error reference lists this case among recording and transcript failures: a returned resource URL gives `401`, and the likely cause is that the bearer token was not included on the follow-up request. The fix is to include the same bearer token on the direct request to that URL.